**New to Agent Skills. What does an instruction file paired with a Python script look like?**

Anthropic's PDF form Skill is a compact example. Its instruction file, `pdf/forms.md`, tells Claude to run this from the file's own directory:

```bash
python ./extract_fields.py <input.pdf> <fields.json>
```

That relative path refers to `pdf/extract_fields.py`, shown here with part of it omitted:

```python
from pypdf import PdfReader

def write_field_info(pdf_path: str, output_path: str):
    """Extract form fields from PDF and store as JSON."""
    reader = PdfReader(pdf_path)
    fields = get_fields(reader)
    with open(output_path, "w") as f:
        json.dump(fields, f)

# ... omitted ...

if __name__ == "__main__":
    if len(sys.argv) != 3:
        print(f"Usage: python {sys.argv[0]} <pdf_path> <output_json_path>")
        sys.exit(1)
    write_field_info(sys.argv[1], sys.argv[2])
```

The script opens the PDF with pypdf's `PdfReader` and saves the form fields as JSON. When the argument count is wrong, it prints a usage message and calls `sys.exit(1)`. Claude can run it without loading the code into context.